**Archive Session Thread (Claude API, beta)**

Archive Session Thread is one of the Claude API's beta sessions endpoints for Managed Agents. It archives a single thread, meaning one execution thread inside a session. The request is `POST /v1/sessions/{session_id}/threads/{thread_id}/archive`, where `session_id` and `thread_id` are both path parameters of type string.

```bash
curl https://api.anthropic.com/v1/sessions/$SESSION_ID/threads/$THREAD_ID/archive \
    -X POST \
    -H 'Content-Length: 0' \
    -H 'anthropic-version: 2026-10-21' \
    -H 'anthropic-beta: managed-agents-2026-04-01' \
    -H "Authorization: Bearer $ANTHROPIC_API_KEY"
```